**Side by side: credentials and domain entries in Claude Tag events**

A Claude Tag Bundle can hold credentials and domain entries, and both produce `ccr_agent_proxy_rule_` events in the Activity Feed. The comparison below is for anyone managing Bundles in claude.ai or with the Claude Tag API, which is in beta and limited to Claude Enterprise organizations.

| Action | Domain entry | Credential |
| --- | --- | --- |
| Add | `ccr_agent_proxy_rule_created` | `ccr_agent_proxy_credential_created` and `ccr_agent_proxy_rule_created` |
| Delete | `ccr_agent_proxy_rule_deleted` | `ccr_agent_proxy_credential_deleted` and `ccr_agent_proxy_rule_deleted` |
| Change | `ccr_agent_proxy_rule_updated` | Depends on the part changed |

For a credential, a new name or new `auth` records `ccr_agent_proxy_credential_updated`. New paths record `ccr_agent_proxy_rule_updated`. New hosts fall under both definitions and record both events.

**Where the ID is.** A domain entry's `id` is always in `rule_id`, and its events leave `injected_credential_id` unset. A credential's `id` moves around:

- `credential_id` on the created, updated and deleted credential events
- `injected_credential_id` on rule-created and rule-updated events
- `cascade_trigger_credential_id` on the rule-deleted event, when the credential was deleted with the API

**When none of those fields helps.** Any other rule event has to be matched through its `rule_id`. Search for the `ccr_agent_proxy_rule_created` event with that same `rule_id`; the feed may not have recorded one, in which case this route is closed. If it exists, read its `injected_credential_id`. An unset value is what a domain entry's event shows. A set value is the credential's `id` at that time. Finish by looking for a later `ccr_agent_proxy_credential_rotated` event whose `previous_credential_id` equals that value, because its `credential_id` then gives the credential's new `id`.